An invoice-sorting app hands hundreds of documents to an agent, and the activity log fills with new workers. The developer wants the ones belonging to the same big batch folded into one group, apart from helpers started for other reasons, and has been guessing from their names.

Claude Managed Agents (beta) supplies the grouping key directly. Each agent in a multiagent session works in a thread, and the session stream emits `session.thread_created` whenever a new thread comes into being. Besides `session_thread_id` and `agent_name`, that event carries `workflow_run_id`. When the thread belongs to a dynamic workflow run, which is a run suited to work with many pieces such as hundreds of documents, the field holds the id of that run. For any other thread it is `null`. The log can therefore group threads that share a `workflow_run_id` and list the `null` ones separately.